While testing a bike-rental booking assistant on Claude Haiku 4.5, a developer sees that Claude's reasoning stays in the context through an availability lookup but is gone once the customer types another message.

This is the model's default. Claude Haiku 4.5 keeps thinking blocks, the content that holds its reasoning, only for the turn in progress. The same default applies to Claude Sonnet 4.5, Claude Opus 4.1, Claude Opus 4 and Claude Sonnet 4 on platforms that still serve them.

The trigger is the type of user message. A tool result continues the turn, so the blocks remain while the availability tool reports back. A user message that isn't a tool result, such as the customer's next question, makes the model strip the earlier blocks. Thinking block clearing on the Claude API can change this default.